Over several months, a site reliability engineer has connected Claude Code to many outside tools, most of which he tried once and forgot. He worries that the full description of every tool is loaded into each conversation, and he is thinking of wiping his setup.

Those connections are MCP servers, and Claude Code already limits their overhead. MCP tool definitions are deferred by default, so only tool names and server instructions enter context until Claude uses a specific tool.

The names and instructions still occupy some space, so pruning helps. He can run `/mcp` to see the configured servers and disable any that he is not actively using. Running `/context` shows what is consuming space, which lets him check how much of the context the servers take up before he decides.